**Q: Say one request in my Claude Message Batch fails. What does that look like on the Rust side, and what can I print about it?**

The failure appears on that request's own result line as `MessageBatchResult::Errored(result)`. To log the error kind with the Anthropic Rust SDK, convert `result.error` into an `anthropic::ErrorEvent` and call `.kind()` on it:

```rust
let id = line.custom_id;
match line.result {
    MessageBatchResult::Errored(result) => {
        eprintln!("[{id}] {:?}", anthropic::ErrorEvent::from(&result.error).kind());
    }
    other => eprintln!("[{id}] {}", other.kind()),
}
```

`line` is one item read from `batches.results(&batch.id).await?`. Printing `id` shows which request failed. A full program adds a `MessageBatchResult::Succeeded` arm as well, which leaves the last arm for canceled or expired requests.